**How to Roll Out Claude Ship**

Claude Ship is Anthropic's product for automating GitHub pull requests. Its three agents, Code Review, PR Steward and Claude Approvals, are adopted separately and repo by repo. Anthropic recommends adding one agent at a time, beginning on a single repo.

1. **Begin with Code Review.** This agent looks for bugs. Connect a GitHub repo and set a monthly spend limit. Look at the average cost per review, then add more repos. Each repo can run at the quick, standard or deep review level, and a `REVIEW.md` file tunes what gets flagged.

2. **Add PR Steward (beta).** This agent works on fixes. Start it in Manual mode, in which it begins only when a developer leaves a comment. Once the team trusts it, turn it on by default.

3. **Add the approval policy.** Claude Approvals (beta) applies a policy file kept in the repo. Start in observe mode, where the agent posts the decision it reached and approves nothing.

4. **Enforce and expand.** When the decisions from Claude Approvals match those of the team's reviewers, enforce the policy, require the check in GitHub, and extend it to more repos.

One dependency links the agents, and it matters at step 3. If an approval policy uses Claude's review, it also runs Code Review on that repo and decides when Code Review runs there. Those reviews are billed, and observe mode does not exempt them.